**What URL and auth do I use to edit a Claude Workspace on Google Cloud, the Anthropic managed setup?**

On Google Cloud (Anthropic managed), the beta Update Workspace call goes to `claude.googleapis.com`. The path starts with your project, continues with `locations/global/claudeOrganization/invoke`, and ends with the usual `/v1/organizations/workspaces/{workspace_id}`. For authentication, send a bearer token that `gcloud` prints from your application default credentials:

```bash
curl https://claude.googleapis.com/v1/projects/$ANTHROPIC_GOOGLE_CLOUD_PROJECT/locations/global/claudeOrganization/invoke/v1/organizations/workspaces/$WORKSPACE_ID \
    -H 'Content-Type: application/json' \
    -H 'anthropic-version: 2026-10-21' \
    -H "Authorization: Bearer $(gcloud auth application-default print-access-token)" \
    -d '{
          "display_color": "#6C5BB9",
          "name": "Workspace Name",
          "tags": {"env": "prod", "team": "platform"}
        }'
```

Besides `Authorization`, this POST request sends `anthropic-version: 2026-10-21` and `Content-Type: application/json`. Set `ANTHROPIC_GOOGLE_CLOUD_PROJECT` and `WORKSPACE_ID` before you run it.